Every Monday, a neuroscience postdoc named Ines repeats the same chores. She re-explains her project to Claude before asking a question, skims journal alerts for new papers, and wonders whether the latest model release would actually do her work any better.

The Claude Academy course AI Fluency for Scientists (beta) has learners build three things that address these chores. The first is a workspace where Claude already knows their research, so they stop explaining it. The second is an agent that finds the new papers in their field and reports to them every week. The third is a five-task benchmark, a set of their own tasks that shows whether a new model is better at their work.